Designing a study, recruiting an audience, launching the conversation and exploring what came back make up the full research loop on the research platform Remesh. A user who wants to do these steps from Claude, staying within their workflow, can add the Remesh connector from the Claude marketplace. Its listing describes the connection to the user's Remesh workspace as secure.